`custom_id` is the identifier that a developer attaches to each request in Claude's Message Batches API, which processes Messages API requests asynchronously. It sits beside `params` in the request object. When results are read, the same value appears as `result.custom_id`, showing which request a result belongs to. The TypeScript SDK example below tags a request and then prints the tag from each result, a step that runs after the batch has ended.

```typescript
const messageBatch = await client.messages.batches.create({
  requests: [
    {
      custom_id: "chapter-7",
      params: {
        model: "claude-opus-5-6",
        max_tokens: 16000,
        messages: [{ role: "user", content: "Outline a chapter on volcanoes" }],
      },
    },
  ],
});

// Once processing_status is "ended":
for await (const result of await client.messages.batches.results(messageBatch.id)) {
  console.log(result.custom_id); // "chapter-7"
}
```